For months, a gardening-advice chat has quietly corrected misspelled plant names in users' earlier messages before each call to Claude. A new hire flags the habit in code review. The reply is that it has never caused an error.

A clean record does not settle the matter. Under preserved thinking, each `thinking` block's `signature` records the conversation before it, and the prefix check tests on replay whether that conversation is unchanged. Correcting a message already sent is an edit. With `prefix_mismatch_behavior` unset, a mismatch may merely be recorded as `thinking_mismatch_allowed`, and an application whose edits went unnoticed can start returning 400s later.

Two remedies exist. The team can fix the edits, for example by correcting a name before the message is first sent and leaving it alone afterward. It can also set `prefix_mismatch_behavior` explicitly to `"error"` or `"drop_block"`; the latter needs `adaptive` thinking.